**Telling a Claude agent how many tokens the whole job has**

*I've used `max_tokens` for years, but it resets with every call. How do I get Claude to pace itself over a long agent loop?*

Give it a task budget. On the Claude API, a task budget tells Claude how many tokens an agent loop has, which paces the whole task instead of a single call.

Treat the number as a target. A task budget isn't a cap, so don't rely on it as a guaranteed ceiling on spend. `max_tokens` works the other way: it's a hard limit on thinking and text together, but only for one request, and each request in a tool loop has its own. The budget guides the overall task, while `max_tokens` bounds the individual calls.